The `version` field in a dependency's `plugin.json` is the value Claude Code compares with a version constraint when that dependency has an `npm`, `archive`, or `command` source. Set it before any plugin constrains the dependency:

```json
{
  "name": "secrets-vault",
  "version": "2.1.0"
}
```

A `plugin.json` that has no version satisfies no constraint at all.